Old Python code that calls the Claude API may still use SDK features that were marked deprecated long ago yet stayed in the package throughout 0.x. A script that imports `HUMAN_PROMPT` and `AI_PROMPT` for the Text Completions API is one example, since that API has been removed from the SDK. Deprecation turned into removal at the major version boundary: the long-deprecated surface is gone as of `anthropic` 1.x.